# Code review: detecting unrecognized model IDs from a Python harness around Claude Code

The harness runs Claude Code in non-interactive mode with `-p` and should report any model ID that the installed version doesn't recognize. Claude Code signals this when it sends a request for such an ID and no `modelOverrides` entry maps it to a recognized model:

```text
[claude-code:unrecognized_model] {"model":"my-proxy-model","query_source":"sdk"}
```

**Submitted code**

```python
if stdout.strip() == '[claude-code:unrecognized_model] {"model":"my-proxy-model","query_source":"sdk"}':
    raise RuntimeError("request was not sent")
```

**Comments**

1. The stream is wrong. With `-p`, the line goes to stderr under every `--output-format`, which leaves stdout parseable with no filtering. Interactive and background sessions send it to the debug log, captured with `--debug` at `~/.claude/debug/<session-id>.txt`.
2. An exact match is fragile. Match the prefix, skip the single space, and parse the one-line JSON object. Later versions can add fields, so read `model` and `query_source` and ignore the rest.
3. The error text is false. Claude Code still sends the request with the ID as configured.
4. More than one line is possible. Each unrecognized ID is reported once per process, and an ID used by a subagent or by background functionality gets its own line.

**Revised code**

```python
import json

PREFIX = "[claude-code:unrecognized_model] "

for line in stderr.splitlines():
    if line.startswith(PREFIX):
        info = json.loads(line[len(PREFIX):])
        print(info["model"], info["query_source"])
```

`model` is the string as configured. `query_source` is the request path: `sdk` for the main conversation of a `-p` run, or a value beginning with `agent:` for a subagent. Versions before v2.1.233 wrote no such line, so the harness finds nothing on them.